`DISABLE_TELEMETRY`, `DO_NOT_TRACK`, `DISABLE_ERROR_REPORTING`, `CLAUDE_CODE_DISABLE_NONESSENTIAL_TRAFFIC`, and `CLAUDE_CODE_DISABLE_WEB_FETCH` are the telemetry and Web Fetch variables that Code sessions follow in Claude Desktop 20.24353.0 or later. An admin sets them in the `env` of the JSON on the Enterprise Admin Console's **Claude Code** page. They also apply in SSH and WSL sessions, unless a launcher on the host drops them, and beside managed settings that don't set `"merge"` for `parentSettingsBehavior`.